**Q: Our service sets its own thinking budget on every request, and I'm picking models through Terraform. My understanding is that the `enabled` thinking type in `anthropic_models` is the one tied to that. Correct?**

That's correct. In the Anthropic Terraform provider's `anthropic_models` data source, `items.capabilities.thinking.types.enabled` reports whether a model accepts thinking with type 'enabled', which means extended thinking with a caller-set `budget_tokens`. Since your service supplies the budget, read the Boolean at `items.capabilities.thinking.types.enabled.supported` for each model you are considering.

Two nearby attributes answer different questions. `items.capabilities.thinking.supported` says whether the model supports the thinking capability in general, and `items.capabilities.thinking.types.adaptive` covers type 'adaptive', where the model decides whether and how much to think.